**Q: When is handing work to a subagent in Claude Code worth it?**

A subagent does a job in a separate context window, with its own system prompt, the tools and your CLAUDE.md, but without your conversation. It runs its own turns, and only its answer, meaning what it chose to report, returns to the main session. Everything else is thrown away. Lydia Hallie's August 14, 2026 article on Claude Code sessions notes the downside: a subagent sometimes re-reads things the main session already had, and it pays for its own turns. For a small job that is just overhead. It pays off when a job produces a lot of output you don't need to keep, such as going through a log.